# How to create an RBAC Group with curl

These steps add a role-based access control (RBAC) group to a Claude Enterprise tenant through the Claude API. They apply only to Claude Enterprise organizations, and the endpoint, `POST /v1/organizations/rbac_groups`, sits among the beta organization endpoints.

**1. Choose a name.** The body takes one parameter, `name`, a string of at least 1 and at most 255 characters. This walkthrough uses `Engineering`.

**2. Make the credential available.** The command reads it from the `ANTHROPIC_API_KEY` environment variable and sends it as a Bearer token in the `Authorization` header.

**3. Send the request.**

```bash
curl https://api.anthropic.com/v1/organizations/rbac_groups \
    -H 'Content-Type: application/json' \
    -H 'anthropic-version: 2026-10-21' \
    -H "Authorization: Bearer $ANTHROPIC_API_KEY" \
    -d '{
          "name": "Engineering"
        }'
```

The `anthropic-version` header is an optional string on this endpoint. The command above includes it with the value `2026-10-21`. The `Content-Type` header declares that the body is JSON.

**4. Check the result.** A successful call comes back with HTTP status 200 and a JSON object describing the new group. In the example response for this request, the object has seven fields: `id`, `created_at`, `name`, `role_ids`, `source_type`, `type` and `updated_at`. Confirm that `name` reads `"Engineering"` and that `type` reads `"rbac_group"`, then keep the `id` value as your record of which group the call created.